The settings page for the IP allowlist (beta) checks your current address against the list when you save, to make sure that you aren't about to lock yourself out of a Claude Platform or Claude Enterprise organization. Include the network you're connecting from for that reason. The check leaves out your servers, your teammates, and any address you might use tomorrow. Home and mobile addresses can often change without notice.